Token counting on the Claude API is part of the Messages API and has the status "Available" for all models. It takes the same structured inputs used to create a message and returns an estimate of the total input tokens. With the Anthropic Python SDK, the `model` argument picks the model to count for:

```python
import anthropic

client = anthropic.Anthropic()

response = client.messages.count_tokens(
    model="claude-opus-5-6",
    messages=[{"role": "user", "content": "Can you write a formal proof?"}],
)

print(response.json())
```